**I incorporated a while back. I assume the tax-season-organizer skill treats me as a corporation by default, and handles S-corps and C-corps the same way?**

Neither assumption holds. The skill, part of Anthropic's Small Business plugin, tells Claude to assume a sole proprietor unless the user specifies otherwise, and to always state that assumption, so you should name your business type. Its table also separates the two kinds of corporation. S-corporation income flows as W-2 wages plus K-1 distributions to the 1040. A C-corporation files a separate corporate return, and self-employment (SE) tax does not apply to it; payroll taxes apply instead.